**0.75 seconds after each edit**

0.75 seconds is how long Claude Code waits, in most cases, for new problems after each edit in the VS Code chat panel. Earlier versions waited 1 to 1.5 seconds. The shorter pause arrived in version 2.1.309 as a speed improvement for Edit and Write.